**Which signing algorithms should I accept for a Claude Code self-hosted session token, and which key do I check it with?**

Accept only ES256, ES384, and ES512. Read the `alg` field in the token header and reject the token if it names anything else. ES256 means ECDSA on the P-256 curve with SHA-256.

For the key, fetch Anthropic's JSON Web Key Set from `https://api.anthropic.com/v1/code/.well-known/jwks.json` and pick the key whose `kid` matches the `kid` in the token header. If that `kid` is absent from your cached set, refetch once before rejecting. With Node.js and `jose`, the allowed list is an option to `jwtVerify`:

```typescript
algorithms: ["ES256", "ES384", "ES512"],
```

Self-hosted environments are in public beta on Team and Enterprise plans.